Raising `limits.event_stream_idle_timeout` is a temporary measure for operators of self-hosted Claude Managed Agents who upgrade from 0.16.0 or earlier. Releases after 0.16.0 began closing an event stream once 10 minutes pass without an event. The client sees no error, and the turn might still be running. The lasting fix belongs in the clients, which should reconnect and list past events. Keep the setting raised until they do.